An account manager keeps client records in one system and delivery tasks in another. She wants a single custom screen that draws on both, and she worries that a newly built app would sit apart from the software her team already uses. Spring.new addresses this with 200+ integrations to existing business systems. On the platform, business teams describe an application in natural language, and Claude, running on Google Cloud's Vertex AI, builds it. Anthropic's customer story calls the relevant capability Multi-Integration Development: Claude connects the application with 200+ business tools, including CRMs (customer relationship management systems) and project management platforms. Those are the two categories that hold her client records and her task lists.